**The `audiences` list and the identifier it holds**

`audiences`, a field of the issuer entry in a self-hosted Claude Managed Agents settings file, names the values that a token's `aud` claim can carry. Its value comes from work done earlier in your OIDC identity provider, where you register the server as an API with an identifier such as `api://cma-server` and have clients request tokens for that API. Copy the identifier into the list:

```yaml
audiences: [api://cma-server]
```